**Q: I already have a Claude account, so I can use Claude Duet automatically, right?**

Not necessarily. Claude Duet, the proactive agent that runs on your Claude account, is in research preview, and during the preview two things determine whether you can use it: your plan and your country. A colleague on a different plan or in another country may therefore get a different answer than you do. The help center lists who can get access, so check there for your own situation. If you don't have access yet, join the waitlist. Once your account has access, you sign in to Claude Duet with the Claude account you already use.